**Effort levels: a one-prompt comparison on the Claude API**

Effort levels are Claude settings that a developer can compare by direct measurement. The method holds the prompt constant: a single prompt goes to Claude once at every effort level. For each run, the developer looks at two quantities, the tokens used and the time taken, and sets the results side by side. Anthropic's thinking examples for Claude Platform cover this procedure under the title "Comparing effort levels."